**How do I start Research in the new combined Claude? Is there a keyboard way, or do I have to hunt through menus?**

Both routes exist in unified Claude, the experience where chat and Claude Cowork share a single conversation. The keyboard way is to type this command in the message box:

```
/deep-research
```

If you prefer clicking, use the **+** button below the message box and choose **Research**. Either one gets you to the Research feature.

Research is something you select, which makes it different from ordinary web search. Web search has no toggle in unified Claude, because Claude searches the web when it helps, unless an Owner on a Team or Enterprise plan has turned web search off for the organization.